Tomasz, a network engineer at a freight company, learns that a colleague set up a server that can receive Claude Code's outgoing requests in place of the hosts those requests name. He wants to know when it was added and which policy it belongs to.

The Compliance API activity feed records this. Such a server is an agent proxy destination: a server to which a rule can send a session's allowed outbound requests instead of the host each request names. Creating one produces a `ccr_agent_proxy_destination_created` activity, which Tomasz can filter for:

```
GET /v1/compliance/activities?activity_types[]=ccr_agent_proxy_destination_created
```

In each result, `destination_id` (for example "apd_01HX...") identifies the new destination. `profile_id` (for example "capp_01HX...") names the agent proxy profile that owns it, a profile being a named, reusable bundle of access policy. A page can be short while `has_more` is `true`, so he keeps paging until it is `false`.